The supervising attorney of a busy consumer clinic is looking at a heavy caseload and asks whether an AI tool should hand students an outline or a full draft. The pedagogy dial in Anthropic's legal-clinic plugin, a setting chosen during `/legal-clinic:cold-start-interview` that decides how much the skills do, has an option for each.

Guide is the default. The skill produces structure, students fill in the substance, and the skill gives feedback; the interview describes it as balanced and says most clinics start there. Assist has the skill produce work product, which students review, edit and learn from by seeing. The interview describes Assist as the fastest, most productive and least pedagogical option, good for high-volume clinics. To move cases fastest he would pick Assist, and for students to write the substance he would keep Guide.